**Knowing when to stop adjusting**

Lena edits a community newsletter and has been moving a Claude setting up and down for a week. She cannot tell whether she has found a good level or should keep experimenting.

The setting is effort, which in Claude Chat and Cowork controls how thoroughly Claude works through a task before returning an answer. Two observations show that it matches the task. First, the job is completed successfully in one turn or a few, without many follow-ups. Second, the time Claude takes to respond feels proportional to what she asked.

If her newsletter layout comes back right after one request and a small tweak, with a wait that suits the job, the level fits. Missed instructions or unfinished work would mean raising effort, while extra verbosity or creeping scope would mean lowering it.